A revenue operations administrator is asked to link an AI agent to the company's Salesforce and Jira. She has two questions: can it update records as well as read them, and what will it be able to see?

In a Claude Cowork plugin, connectors do this job. They are two-way integrations built on MCP, the Model Context Protocol, a universal standard for connecting AI applications to external data and tools. Connectors let Claude read from and write to systems a team already uses, including Salesforce, Slack, BigQuery, Docusign, Jira, Google Workspace and a growing directory of others. That answers her first question: writing is supported along with reading.

For the second, Anthropic's deployment guide says connectors respect existing permissions: "Claude sees what the user sees." Claude's view of a connected system follows the access of the person using it.